**Stamp a watermark on every page with pypdf. How does the research-agent demo's pdf skill do it?**

The `pdf` skill in the research-agent demo of anthropics/claude-agent-sdk-demos keeps the watermark in its own PDF and takes the first page of that file with `PdfReader("watermark.pdf").pages[0]`. For each page of the document it calls `page.merge_page(watermark)` and then adds the merged page to a `PdfWriter` with `writer.add_page(page)`. Saving happens through `writer.write(output)`, on a file opened in `"wb"` mode.

```python
from pypdf import PdfReader, PdfWriter

watermark = PdfReader("watermark.pdf").pages[0]

reader = PdfReader("document.pdf")
writer = PdfWriter()

for page in reader.pages:
    page.merge_page(watermark)
    writer.add_page(page)

with open("watermarked.pdf", "wb") as output:
    writer.write(output)
```